**Code review: collecting and storing plan-mode output**

The submitted Python code handles messages from a Claude Agent SDK agent running with `permission_mode="plan"`, the mode in which the agent writes a plan and does not act on it.

```python
for block in msg.content:
    plan_content.append(block.text)
open("plan.md", "w").write("\n\n".join(plan_content))
```

**Unguarded access.** The loop assumes that every message has `content` and every block has `text`. The `capture_message_content` helper in the Claude Cookbook chief of staff notebook (September 2025) tests each attribute with `hasattr` before reading it.

**Two places are missed.** That helper collects from three: text blocks, the parameters of Write tool calls, and a non-empty final `msg.result`. For Write calls it requires a block of type `"tool_use"` named `"Write"` whose `input` is a dict, and it then reads the `"content"` and `"file_path"` keys.

```python
if hasattr(msg, "content"):
    for block in msg.content:
        if hasattr(block, "text"):
            plan_content.append(block.text)
        if hasattr(block, "type") and block.type == "tool_use":
            if hasattr(block, "name") and block.name == "Write":
                if hasattr(block, "input") and isinstance(block.input, dict):
                    if "content" in block.input:
                        write_tool_content.append(block.input["content"])
                    if "file_path" in block.input:
                        write_tool_paths.append(block.input["file_path"])
if hasattr(msg, "result") and msg.result:
    plan_content.append(msg.result)
```

**A fixed file name.** Each run overwrites `plan.md`. The notebook's `save_plan_to_file` puts the date and time in the name, following the pattern `plan_%Y%m%d_%H%M%S.md`. It writes to an output directory that defaults to `chief_of_staff_agent/plans`, creates that directory with `mkdir(exist_ok=True)`, and returns the `Path` of the Markdown file so the caller can report where the plan is.

```python
plans_dir = Path(output_dir)
plans_dir.mkdir(exist_ok=True)
timestamp = datetime.now().strftime("%Y%m%d_%H%M%S")
plan_file = plans_dir / f"plan_{timestamp}.md"
```

Requested changes: add the guards, capture all three kinds of content, and save under a timestamped name.